A measured improvement in quality is the test for running Claude Sonnet 5.5 above `high` effort. Without one, everyday work stays at `high` or lower, where the model seldom launches reviews unprompted. Above that line, expect far longer thinking and replies, extra verification passes after the task ends (at times through subagents, if your harness provides any), and related fixes made along the way. Up-front thinking also cannot be disabled, since `between_tools` isn't accepted. The levels with these traits are `xhigh` and `max`.